**The step between editing `devcontainer.json` and running Claude Code**

Adding the Claude Code feature to `devcontainer.json` is followed by a rebuild of the dev container, the Docker environment that the file describes. How you trigger it depends on the tool, so someone using the Dev Containers CLI, GitHub Codespaces or another IDE uses the rebuild action which that tool provides. VS Code users start from the Command Palette, reached with `Ctrl+Shift+P` on Windows and Linux and `Cmd+Shift+P` on Mac. The entry to choose there is **Dev Containers: Rebuild Container**.